The maker of an interactive-fiction engine has settled on the Claude Mythos family and must now pick a cloud. One requirement is fixed: when a scene request is declined, another model should be tried without retry code in the engine.

Client-side fallback meets it. This beta SDK middleware for the Messages API sends a refused request to the next listed model. Its support for Mythos models varies across these platforms:

| Platform | Mythos models listed |
| --- | --- |
| Amazon Bedrock | Claude Mythos 5.1, Claude Mythos 5 |
| Amazon Bedrock (bedrock-runtime) | Claude Mythos 5.2, Claude Mythos 5.1 |
| Claude Platform on AWS | None |
| Microsoft Foundry (hosted on Azure) | None |

That rules out Claude Platform on AWS and Microsoft Foundry (hosted on Azure) for this design. Claude Mythos 5.1 is the one version that both Bedrock options list.